**We want people with Claude accounts to keep DMing Claude in Slack, but not people without one. Will the restriction toggle do that?**

It stops organization-billed DMs from members without a Claude account, with one side effect: members without a Claude account in your organization can't use Claude in channels either. In the Claude Tag admin settings, go to **Claude's access > Channels > Slack**, open the **Advanced** tab, and turn the toggle on under **Access**. You must be an Owner of your Claude organization.

On Team it's labeled **Restrict to your organization**, and it doesn't always require sign-in in Slack Connect channels. On Enterprise it's **Restrict to roles with Claude Tag access**, which admits only members whose role grants the **Claude Tag in Slack** capability. Some organizations see the earlier **Members** dropdown instead.